**Notebooks and conda in Kilo by Anaconda?**

Both are included, per the product's listing on the Claude marketplace. Kilo by Anaconda puts three things in one app: writing code with an agent, running notebooks and managing conda environments. The listing also says users get access to 19,000 vetted packages. It files these features under the heading "Code, analyze, and build with AI," which places analysis work in notebooks alongside the agent-written code rather than in a separate tool.